# Forum answer: "My usage chart is scrambled and has holes after migrating"

> I swapped `/v1/organizations/usage_report/messages?starting_at=2026-09-01T00:00:00Z&ending_at=2026-09-08T00:00:00Z&group_by[]=model&bucket_width=1d` for the Python SDK call below. The days now come back out of order and some are missing.

```python
import anthropic

client = anthropic.Anthropic()

rows = client.beta.organization.analytics.usage.list(
    starting_at="2026-09-01T00:00:00Z",
    ending_at="2026-09-08T00:00:00Z",
    time_bucket_width="1d",
    group_by=["model"],
    limit=1000,
)
```

Your translation is correct, and each row gives you `row.starting_at`, `row.group.model` and `row.usage.total_tokens`. What changed is the response shape.

The legacy Usage and Cost API handed you a ready-made calendar: time buckets from oldest to newest, empty ones included, each with a `results` list holding dimensions and metrics side by side. The beta Usage and Cost Analytics API returns rows ranked by `order_by`, which defaults to `total_tokens` on the usage endpoint. Every row has its own `starting_at` and `ending_at`, with dimensions under `group` and metrics under `usage` (or `cost` on the cost endpoint). A day and model pair with no usage has no row, which explains the holes.

To rebuild the calendar, keep `time_bucket_width=1d`, your existing grouping and `limit=1000`. Add the query parameters `order_by=time&order=asc`, group the rows by `starting_at`, and insert zeros for absent days. Skip the zeros for recent days, because their data might not have arrived yet.

If you widen the chart, note that a request can cover 31 days at most, and `starting_at` has to be on or after January 1, 2026 and within the last 456 days. Legacy requests could span any range, but longer ranges now take several requests.